**Hoping for three points after a model migration**

A developer moving a Claude app to a new model hopes for a three-point improvement on the eval. Whether the eval can detect that depends on how much scores move on their own. If the pilot run shows variation of similar size, the gain would be hard to distinguish. Putting the two numbers side by side, the hoped-for change and the pilot's noise floor, is part of the minimum pre-run audit.